# Five mistaken beliefs about Claude Tag domain entries

Each claim below is false. All of them concern domain entries, the allow and block rules inside a Bundle, as managed through the Claude Tag API (beta; Claude Enterprise organizations only).

**"The 500-entry cap counts only what my script added."** The cap covers everything in the Bundle, including entries added by people. When the Bundle holds 500, the next add request returns `400` with `domain_limit_exceeded`.

**"A path pattern may be 1,024 characters long."** The limit on each RE2 regular expression in `path_patterns` is 1 to 1,024 *bytes*. A pattern outside that range gets a `400` without an error code.

**"To block a host that is now allowed, I must delete the allow entry and add a new one."** An update can convert an entry that isn't read-only. In the Python SDK, pass these two arguments to `client.beta.organization.claude_tag.bundles.domains.update(...)`:

```python
match={"ports": None, "methods": None, "path_patterns": None},
action={"type": "block"},
```

The result is a block entry for all requests to that entry's hosts.

**"An entry that requires approval has its own action type."** It is returned as a block entry and refuses requests as one. The approval requirement makes it read-only, and nothing in the response sets it apart from any other read-only block entry.

**"Where a Bundle is attached fully determines when its entries are checked."** In an environment that Anthropic hosts, Agent Proxy works from the Slack channel outward to wider levels, but an entry can have its own priority that shifts its position in that order of precedence. Such an entry is read-only in the API, which doesn't show the priority.